**`input_required` and `tasks/update`**

`input_required` is the status that a task in MCP Tasks (a Model Context Protocol extension) takes when the server needs input midway, such as an elicitation asking the user for confirmation. In that state the `tasks/get` response includes an `inputRequests` map holding elicitations or other server requests. The client fulfills them by sending `inputResponses` through `tasks/update`. The exchange requires no second connection and no unsolicited server-to-client messages.